**Q: If I upload a new version of our org's Plugin through the Claude API, members get it automatically unless someone pinned the served version. Do I have that right?**

Yes. The Create Plugin Version endpoint adds a version to an organization-owned Plugin by uploading the new version's files:

```
POST /v1/organizations/plugins/{plugin_id}/versions
```

The new version becomes the one served to members unless the Plugin's served version has been pinned. Pinning happens when someone uses Update Plugin (`POST /v1/organizations/plugins/{plugin_id}`) to choose which stored version is served, for example to roll back to an earlier one. After that, later uploads through the API are stored but no longer change what members are served, and pinning cannot currently be undone.